**`webhook-id`, `webhook-timestamp`, `webhook-signature`: the signing headers**

These three headers make up the signature scheme on Inference hooks requests, which Anthropic sends to a Claude Enterprise organization's AI security server to obtain allow or deny verdicts. The scheme follows the Standard Webhooks specification. Anthropic writes the names in lowercase, but a proxy is free to change their case, so the lookup has to be case-insensitive. In Python, with `headers` as a dictionary of request headers:

```python
lowercased = {name.lower(): value for name, value in headers.items()}
message_id = lowercased["webhook-id"]
timestamp = lowercased["webhook-timestamp"]
signatures = lowercased["webhook-signature"]
```